Finding the starting point for a 0.x to 1.x upgrade of the Claude API's Python SDK takes two lookups. First, open the dependency manifests and read the requirement they declare for the package. Second, where a project environment exists to run code in, ask the interpreter what is installed:

```bash
python -c "import anthropic; print(anthropic.__version__)"
```

The output is the installed `anthropic` version. With no environment at hand, only the declared requirement can be read.